**Reviewing a proposal to build our own sync tool between Git and Claude Platform. Does Anthropic already recommend something for this?**

Yes, and it is worth evaluating before you build. Anthropic's command-line tool, `ant`, includes the command `ant apply`, which is the recommended way to keep Claude Platform resources as version-controlled files. It handles agents, environments, skills, memory stores, vaults and deployments.

```
ant apply
```

The CLI is also broader than that one command. `ant` exposes every API resource on Claude Platform as a subcommand, so the tool that applies your files is the same one you can use from a terminal to work with an individual resource.